# Decision guide: choosing a chat endpoint in the Compliance API

Several endpoints in Anthropic's Compliance API act on a single Claude chat or on a file that the assistant made. The right one depends on what you want back, or what you want removed.

**Do you want to read the conversation?** Use Get chat messages. For the chat named by `claude_chat_id`, it retrieves the message history along with file metadata.

```
GET /v1/compliance/apps/chats/{claude_chat_id}/messages
```

**Do you want details about a file that the assistant created via tool use?** Such a file is called a Claude-generated file and is identified by `claude_gen_file_id`. Get Claude-generated file metadata returns its metadata.

```
GET /v1/compliance/apps/chats/generated-files/{claude_gen_file_id}
```

**Do you want that generated file's bytes?** Append `/content` to reach Download a Claude-generated file, which downloads the binary content.

```
GET /v1/compliance/apps/chats/generated-files/{claude_gen_file_id}/content
```

**Do you want the chat gone?** Use Delete chat, which takes the same `claude_chat_id` parameter as Get chat messages.

```
DELETE /v1/compliance/apps/chats/{claude_chat_id}
```

This last choice differs from the three GET requests because it destroys data. It permanently deletes the chat, every message associated with it and every file associated with it, and the deletion cannot be undone. Any messages or files that you need to retrieve from the chat should be retrieved before this call is made.